**Q: I figured that intermediate results in programmatic tool calling vanish once the request ends, since they stay out of the context window. Does that make the feature eligible for zero data retention?**

It doesn't. Programmatic tool calling is not eligible for zero data retention.

The reason lies in where the work happens. With this Messages API feature, Claude writes code that calls your tools, and that code runs in the same sandbox containers that the code execution tool uses. Data in those containers, which includes execution artifacts and outputs, is kept for up to 30 days. Filtering results before they reach the model's context window lowers token use, but the container retention period still applies.